**Q: Can the reader click through an html-plan state machine, and can other content react to where they are?**

Both work. In a `doc-machine`, each state's screen goes in a `<div data-state="…">` after the script block:

```html
<div data-state="scheduled"><doc-mock …>…</doc-mock></div>
<div data-state="failed"><doc-mock …>…</doc-mock></div>
```

The reader sees the diagram, one line about the current state, and that state's screen. A tap on a state moves there, and the arrows out of it light up. The html-plan page also publishes the current state like an answer. For a machine named `msg`, this element shows only in the `failed` state:

```html
<div data-if="msg=failed">…</div>
```